**Two of our Claude Managed Agents agents use the same model, yet one is billed at higher token prices. The only difference I can spot is a speed setting. Could that be it?**

Yes, if the pricier agent has `model.speed` set to `"fast"`. That value puts the agent in fast mode, and Claude Managed Agents bills it at fast mode premium pricing instead of the model's standard token rates. This is one of the Messages API pricing rules that also holds inside sessions.

While you compare the two configurations, glance at `model.inference_geo` as well. A value of `"us"` is a separate cause of higher token charges, since it applies a 1.1x multiplier. If speed really is the only difference, `"fast"` explains the gap.